No charge applies when a Claude Console organization on the Claude API retrieves its daily, per-user Claude Code productivity metrics programmatically. There is a prerequisite, though: the organization must have Admin API access, and one of its organization admins must create a Console Admin API key. With those in place, the team can call the Claude Code Analytics API.